**Is Claude in Chrome still a beta, and which plans get it?**

No, the beta period is over. Anthropic announced that Claude in Chrome had left beta and become generally available, and the release covered every paid Claude plan. The condition to note is the word "paid": the announcement tied availability to paid plans. For people whose account belongs to an Enterprise organization, there is one more factor, because Enterprise admins control whether Claude in Chrome is turned on for their organization.